The sponsor's reviewer has just left a cardiology clinic after spotting two unsigned pages, and the physician leading the study there wants to know what happens next and who hears about it.

Her protocol was generated with the clinical-trial-protocol skill from Anthropic's anthropics/life-sciences GitHub repository. Its guidance for Section 10.7 Clinical Monitoring sets out a short sequence. The monitor, the person who visits the site to check study conduct and data, prepares a monitoring visit report after each visit. That report is submitted to the sponsor. The site receives the findings and responds to any issues, and corrective actions are followed up.

For the physician, this means the unsigned pages can appear as findings that reach both the sponsor and her clinic. Her team responds to them, and whatever corrective action results is then subject to follow-up.